**Q: I typed `@claude review` in a comment on line 42 of the diff and nothing happened. Then I edited an older comment to add it, and still nothing. Does it matter where I put it?**

It does. Code Review isn't started by the command when it sits in an inline comment (one attached to the diff, like yours on line 42), in the body of a review, or in an edit to an existing comment. Both of your attempts fall into those cases.

Post `@claude review` again, this time at the very start of a new top-level comment on the pull request. Then watch for a **Claude Code Review** check run titled **Code review queued...** or **Code review in progress...**. Other conditions still apply, including write access to the repository.